**Can I try a customer-managed key and detach it later?**

*While setting up Enterprise Frontier Safeguards, I'd like to attach our own encryption key to a workspace for a week and roll back if anything breaks.*

A rollback won't be available. Attaching a customer-managed encryption key to a workspace is permanent, so it can't be treated as a temporary experiment. It also turns off some features. Before you attach the key, check which features get turned off and compare them with what the workspace depends on. Allow for timing as well: on a workspace that already serves traffic, a customer-managed key takes up to a day to take effect. Enterprise Frontier Safeguards (EFS), the Zero Data Retention offering that uses storage you own, is in beta.